Where do the restrictions go? Yara had drafted a request for a dog-grooming salon's appointment-notes assistant with the on/off settings sitting beside the assistant's name, and the nesting looked wrong to her.

In Claude Managed Agents (beta, `managed-agents-2026-04-01`), a body for `POST /v1/agents` that creates a restricted agent can have just three top-level fields: `name`, `model` and `tools`. The toolset-wide `default_config` and the per-tool `configs` belong one level down, inside the built-in `agent_toolset_20260401` entry:

```json
{
  "name": "Restricted Agent",
  "model": "claude-opus-5-6",
  "tools": [
    {
      "type": "agent_toolset_20260401",
      "default_config": { "enabled": true, "permission_policy": { "type": "auto" } },
      "configs": [
        { "name": "bash", "enabled": false },
        { "name": "web_fetch", "enabled": false },
        { "name": "web_search", "enabled": false }
      ]
    }
  ]
}
```

Yara moves both settings into that entry and creates the agent before starting any session. Because `auto` can pause a call for approval, unwatched runs should get `deny`, and she should never `allow` every paused call.